Yuki is debugging a run that behaved oddly last week. The saved agent has been edited since then, so reading its current settings tells her little about what was in force at the time.

The answer is in what Managed Agents (Claude API, beta) returns from `POST /v1/sessions`. The response is a session object with `type: "session"` and an `id`. Its `agent` field is the resolved agent definition, a snapshot taken at session creation time, with fields such as `model` and `mcp_servers`. That snapshot shows what her run started with.

The snapshot also includes `execution_identity`, the execution principal copied from the agent at creation. This field is always present, so her code needs no check for a missing value. When runs carry no customer-named principal, it looks like this:

```json
{"type": "service_account"}
```